Someone who wants to handle maps, data, analysis, field apps and reports by writing requests in plain language can find a plugin for that purpose in the Claude marketplace. It is meant to cover a whole geographic information system (GIS) workflow rather than one piece of it. The plugin is called GIS Cloud, and its marketplace page offers an "Add to Claude" link.